In a product team's Slack channel, Claude works both in the main channel feed and inside threads. Leilani, a designer, spent an hour with Claude in a thread about onboarding screens, and she pictures the main feed as the same running conversation with replies folded underneath.

Claude Tag, the second generation of the Claude app in Slack, divides the work differently. A session is the unit of work behind one conversation, and every thread binds to its own persistent session. A channel where Claude works at the top level, outside threads, also carries one session for the channel itself. That channel session is separate from the session of every thread. For Leilani, the main feed and the onboarding thread are therefore two distinct sessions. To continue the onboarding work in the session where it began, she replies inside that thread.